Tomás staffs the help desk at an insurance firm. He hears that administrators will push a policy on Monday to stop Claude Code's reporting to Anthropic, and he starts drafting an email telling two hundred developers to click accept when a prompt appears.

He can discard the draft. The policy goes out through Claude Code managed settings, the settings an organization deploys to its developers, and it looks like this:

```json
{
  "env": {
    "DISABLE_TELEMETRY": "1"
  }
}
```

When managed settings give `DISABLE_TELEMETRY` a value of `1`, Claude Code applies it without showing the user the approval dialog. Developers have nothing to confirm, and the absence of a prompt doesn't mean the policy failed to arrive. If the policy was delivered as a file, Tomás can check a machine by running `/status` in Claude Code, which lists the file as a setting source.